To keep requests small, a smart-home voice hub trims old turns from each conversation and removes tool definitions for devices that go offline. The maintainer is about to change the model ID from Claude Fable 5.1 to `claude-fable-5-2`, and both habits need a review first.

The November 9, 2026 launch of Claude Fable 5.2 and Claude Mythos 5.2 brought a breaking change involving the Claude API's prefix check. On these two models, a request that failed the check while `prefix_mismatch_behavior` was unset got a 400 error, and this applied on every account.

The guidance at launch was to check, before switching, whether code changes `system`, `tools`, or earlier messages. The hub does two of these things: dropping offline devices changes `tools`, and trimming old turns changes earlier messages. The maintainer should also confirm whether the requests set `prefix_mismatch_behavior` at all.